**The current way to request interactive gateway sign-in in Claude Desktop**

To have Claude Desktop users sign in to an LLM gateway with their own work accounts, set `inferenceCredentialKind: "interactive"` in managed configuration, together with `inferenceGatewayOidc` for the identity provider's details. That credential kind is the replacement for a deprecated value. If a configuration you maintain still contains `inferenceGatewayAuthScheme: "sso"`, switch it over, and check the configuration changelog to learn which versions of the app read `sso`.